**Why some Office agents traces contain no upload records**

Office agents deployments that run on Amazon Bedrock, Google Vertex AI or a gateway don't offer file upload, so their custom OpenTelemetry collector never receives upload spans. When users sign in with a Claude.ai account, as in a Claude Enterprise organization, each uploaded file gets its own CLIENT span: three uploads in one turn yield three spans. These are nested under the turn's root `agent.query` span and are named `file.upload`.